**Shape of a `tool_result` block**

`tool_result` is the block type that returns a client-side tool's output to Claude. It has three keys in Anthropic's Python support chatbot: `type`, `tool_use_id` and `content`. The block sits inside a list, and that list is the `content` of a message whose role is `"user"`. The identifier is copied from the `id` of the `tool_use` block in which Claude requested the tool.

```python
tool_use_id = tool_use.id

{
    "role": "user",
    "content": [
        {
            "type": "tool_result",
            "tool_use_id": tool_use_id,
            "content": f"{result}",
        }
    ],
}
```